The grouping `tags.claude_apps[<key>]` asks Claude Platform's Usage and Cost Analytics API (beta header `analytics-usage-cost-2026-08-24`) for chat and session tag values, where `<key>` is the tag key:

```
tags.claude_apps[<key>]
```

Code then reads each row's value from `claude_apps`, using the tag key as it's stored, which is the spelling that rows show. If every row comes back without a value, recheck the grouping, recheck the spelling used to read the value, and confirm that the tag is allowed on chats and sessions.